Marta runs a research agent that rewrites its system prompt on every turn. Her API account dates from early 2026, and the agent worked on Claude Fable 5.1. After she switched to Claude Fable 5.2, multi-turn requests began returning errors.

The cause is preserved thinking in the Messages API. Thinking blocks are encrypted records of Claude's reasoning, and the API returns an error if the system prompt, tools, or messages preceding one were modified. On Claude Fable 5.2 and Claude Mythos 5.2, this check applies to all API accounts, whatever their creation date, so her older account gets no exemption.

Marta should send each block back with the same context that produced it. While she updates the agent, she can opt in to dropping the affected blocks, but only as a stopgap, because dropping can significantly increase output tokens.